**Allow signing in to apps without an API key (Claude Console setting)**

**Allow signing in to apps without an API key** is a setting on the Security page of a Claude Console organization. Claude Code normally offers two ways to sign in with Console: a keyless route that stores an OAuth token as an Anthropic profile, and a route that creates an API key. When this setting is turned off, developers who sign in to Claude Code with Console have to use an API key. Only someone who holds the Admin role in that Console organization can change it.